**Questions about cost in an eval hill-climb**

An eval hill-climb (`/claude-api hillclimb`) changes a Claude-powered app round by round and scores each variant against a fixed eval. Its per-round status table has two money columns, `$/run` and `spend`.

**Where do the dollar figures come from?**
Both columns come from `cost_usd`. The full report viewer derives that value when the viewer is on disk. Without it, you compute `cost_usd` yourself from each result row's `model` × `usage`.

**Can the runner keep a running total for the budget?**
No. Cumulative spend is never a maintained counter. It is calculated from the files:

```
cumulative spend = sum(cost_usd) over every vN/results.jsonl
                 + billed usage on failed attempts in each variant's errors.jsonl
```

**Why include attempts that produced no score?**
Failed spend is still spend. The `errors.jsonl` sidecar records the billed `usage` of those attempts, and omitting it understates the total.

**How do I see whether a round got cheaper?**
After the baseline, `$/run` carries a multiplier against baseline, as do out toks and tool calls, and notable shifts get an up or down marker. In one illustrative table, setting `effort=medium` shows `$1.40 (0.5×) (down)` against a baseline of $2.60. In that same row s/turn is 11.2 against 19.8, and test is 0.68 against 0.62.

**My `report.html` has no cost columns. Why?**
It is probably the lite report, which displays only the primary metric. In that case the markdown status table carries the guardrail, perf, `$/run` and `spend` columns. The full viewer shows the whole table in its Summary tab, at `report.html#tab=summary`, where it is sortable and the diff drawer is one click away.